**Getting the token back on Claude's requests in Claude Tag**

A federated connection in Claude Tag needs no extra allowance for the requests it covers. An overlapping allowance can do harm: when it takes precedence over the connection, requests leave without a credential, and your gateway sees no token or AWS or Google Cloud refuses the call. To restore the token, find the allowed domain entry that covers the connection's hosts, then either delete it or edit it until those hosts fall outside it.